The multiagent extension in the Slack × Claude Managed Agents quickstart (anthropics/claude-quickstarts) sets up a coordinator with a roster of subagents. It is configured in the agent definition file, `agents/slack-assistant.md`:

```
multiagent: {type: coordinator, agents: [./<other>.md]}
```

When `ant apply` from the `ant` CLI runs, it resolves the path to the other agent file and pins the version.